**Making long replies arrive sooner**

Chloe develops a live writing aid for newsroom editors, who watch drafts appear on screen and complain that long ones crawl. She has been shortening the requested drafts just to cut the wait.

The beta Claude API has a `speed` parameter that sets the inference speed mode for a request. It takes `"standard"` or `"fast"`, and `"fast"` enables high output-tokens-per-second inference:

```json
{"speed": "fast"}
```

There is a condition to check. Some models require the `fast-mode-2026-02-01` beta header when `speed` is `"fast"`. Beta names are passed in the `anthropic-beta` header:

```
anthropic-beta: fast-mode-2026-02-01
```

Chloe should find out whether her model is one of those before shipping. The parameter is optional, and the beta token-counting endpoint, `POST /v1/messages/count_tokens`, accepts it too.